# Automatic Mode Detection in Claude Code Action

Claude Code Action is a general-purpose Claude Code action for GitHub pull requests and issues, published in the repository anthropics/claude-code-action. It can answer questions and implement code changes. The way it runs is called its execution mode, and the action selects that mode itself from the workflow context, so a workflow author does not configure a mode by hand.

Two modes exist, and each has two names. Interactive Mode is also called tag mode, and Automation Mode is also called agent mode.

The selection follows three rules:

1. If the workflow provides the `prompt` input, the action runs in agent mode for automation.
2. If there is no `prompt` but @claude is mentioned, the action runs in tag mode for interaction.
3. If neither is present, no action is taken.

The second rule names the @claude mention, and the fuller description of tag mode lists three triggers: an `@claude` mention in a comment, the assignment of an issue to the claude user, and the application of a label. All three carry the same condition, which is that no explicit `prompt` has been given.

Automatic mode detection is described in `docs/experimental.md`, the project's page on experimental features. That page opens with a warning: "Experimental features are considered unstable and not supported for production use. They may change or be removed at any time."